Connect tokens for MCP tunnels in Claude Enterprise are subject to the organization's IP allowlist. Any tunnel install that uses a connect token therefore needs its own entry on that list. The token of a research preview tunnel is treated differently, as the allowlist places no limit on where it works. Review the allowlist before migrating a research preview tunnel in claude.ai.